**Q: `claude --cloud` uploaded my local repo, but the new file I just created isn't in the session. What gets sent?**

When Claude Code uploads a local repository for a cloud session, it sends a bundle. For a full clone, that bundle holds your repository history across all branches, plus uncommitted changes to tracked files. Untracked files are not included, which explains a missing new file. Run `git add` on each file that the cloud session should see before you start it.

Uncommitted changes have platform-specific exceptions. On macOS, Linux, and WSL, the upload leaves out uncommitted changes to some credential and key files, and to files that a git filter such as Git LFS manages.